**Counting the work across accounts and regions**

A network-documentation vendor has eight AWS accounts for client traffic, each calling Claude in three regions. The project manager multiplies eight by three and budgets twenty-four applications, all by hand in the console.

The count for setting up zero data retention (ZDR) for end customers on Amazon Bedrock is different, because the steps have different scopes. Requesting access happens once per account and isn't repeated per region, so eight accounts need eight requests. With many accounts, the AWS CLI is the route to use: run `aws bedrock start-trusted-access-program-account-application --program-identifier anthropic-zdr-platform --region us-east-1` in each account when the admin is ready.

The regional multiplication applies later. Checking the models and setting the retention mode must be done in every AWS region that the vendor uses, and only in accounts that have ZDR. Accounts kept for ineligible customers or internal usage stay out of that step.